After a private Model Context Protocol (MCP) server starts working as a custom connector in claude.ai, a backend team may expect to call it through the Messages API or from Claude Managed Agents too. The tunnel that serves the connector is the Claude Enterprise kind, meant for members in claude.ai. API and Managed Agents access to that same server calls for a separate MCP tunnel on Claude Platform.